Writing a transcript without being able to read it back is the access Anthropic gets under `transcripts/` in an Enterprise Frontier Safeguards (EFS) Amazon S3 bucket for Claude, along with listing and permanent deletion there. That is the transcripts role, whose sessions identify their job as `anthropic-efs-transcripts`, `anthropic-efs-transcripts-removal` or `anthropic-efs-transcripts-check`. Review work goes through another role that reads no transcript and never writes, alters or deletes your responses. Two of its source identities, `anthropic-efs-review-cases` and `anthropic-efs-review-responses`, carry every grant apart from removal. Listing versions and deleting cases, summaries and notices is all that the third, `anthropic-efs-review-removal`, does in S3.